Reviewing a pull request for a chess-coaching app, a senior engineer is puzzled. The new Python code creates its Claude client with empty parentheses, and she can't see how it knows where to send anything.

```python
from anthropic import AnthropicAWS

client = AnthropicAWS()
```

This is valid. `AnthropicAWS`, the Python SDK's client for Claude Platform on AWS (in beta), reads two settings from the environment: the region from `AWS_REGION` and the workspace ID from `ANTHROPIC_AWS_WORKSPACE_ID`.

What the reviewer should check is the deployment configuration. If the client can't find a workspace ID, it fails with an error. It also fails if it needs a region and finds none, because there is no default region. A region is needed to sign requests with SigV4 and to build the base URL; with an API key plus a base URL in `ANTHROPIC_AWS_BASE_URL`, none is needed.